Marisol, newly appointed to lead an immigration clinic, has her handbook open and expects the first setup question to be about the kinds of cases she takes. She wants to know what actually comes first so she can prepare.

In the `legal-clinic` plugin from Anthropic's claude-for-legal repository, the `cold-start-interview` skill begins with Part 0, which comes before anything else. Part 0 covers three things:

1. Who is running the setup, through a check that the user is the supervising attorney.
2. Ethical and confidentiality preconditions.
3. Which integrations, such as Clio or document storage, are connected.

Claude writes the Part 0 answers to the plugin config, the file `~/.claude/plugins/config/claude-for-legal/legal-clinic/CLAUDE.md`, under the headings `## Who's using this` and `## Available integrations`. Marisol's practice-area questions arrive afterward, in Part 1.